# Planner and reviewer compared: the road trip planner's two agents

The road trip planner quickstart in anthropics/claude-quickstarts runs two Claude Managed Agents. The planner drafts a trip and hands the draft to a second agent, an Opus reviewer running as a session thread, for a quick critique.

| | Planner | Reviewer |
|---|---|---|
| Job | Drafts the trip | Gives a quick critique of the draft |
| Outside calls | National Park Service and Windy APIs, using keys it never holds | None |
| Tool limits | `web_search` and `web_fetch` disabled | Whole toolset deny-by-default |
| Defined in | `agents/roadtrip-planner.md` | `agents/plan-reviewer.md` |

**Why the planner has no web tools.** The quickstart demonstrates vault credentials. Its CLAUDE.md states that with `web_search` and `web_fetch` switched on, the answer comes from the open web and the vault demo proves nothing, so both stay disabled.

**Why the reviewer has no tools at all.** Its toolset is configured this way, and its prompt says the same thing:

```
default_config: {enabled: false}
```

CLAUDE.md gives three reasons. The review must come from the draft alone. A poisoned draft must have no tool to reach. The rail in the interface must not fill with a second agent's curl calls.

**What connects them.** The handoff is triggered by the planner's prompt. A part of that prompt titled "Review step" decides when the planner messages the reviewer. The user never asks for a review, and the app sends nothing to start one. If an edit weakens "Review step", the review silently disappears.